Staff at a wind-farm operator keep Claude's Slack guidance in a file with tab-indented checklists and Windows line endings. It uploads fine for weeks. Then someone pastes in a snippet copied from terminal output, and the upload fails with `400`.

The file becomes the `instructions` of a Claude Tag Bundle through Update Bundle (Claude Tag API, beta, Claude Enterprise organizations only). Tabs, line feeds, and carriage returns don't count as hidden characters, so the formatting can stay. The API refuses text that holds hidden characters: control characters, directional formatting characters, or runs of invisible characters are examples. The developer should look for those in the pasted snippet, remove them, and resend.

One exception applies. The hidden-character check is skipped when the text is identical to the stored instructions, so resending unchanged text doesn't trigger it.